**Does the Python browser driver need serializing first?**

*A teammate's TypeScript code calls `toJSON()` on the browser driver before sending it. What's the equivalent step in Python?*

There is no extra step in Python. When you run the beta browser toolset without the tool runner, the Python SDK takes the driver instance itself, meaning an instance of your `BetaAbstractBrowserToolset20260801` subclass, as an entry in `tools`:

```python
response = client.beta.messages.create(
    model="claude-opus-5-6",
    max_tokens=1024,
    tools=[browser],
    messages=messages,
)
```

The TypeScript SDK is the one where you pass the result of `toJSON()`:

```typescript
const response = await client.beta.messages.create({
  model: "claude-opus-5-6",
  max_tokens: 1024,
  tools: [browser.toJSON()],
  messages
});
```

Both versions go through `client.beta.messages.create`. In each, `browser` is the driver object that operates your browser, and `messages` is the conversation your loop maintains.